**Skipped review days pile up**

When a law student skips scheduled flashcard reviews, the missed days compound. Nothing in the tool compels a catch-up session; it displays the cards that have come due, and whether to drill them is the student's call. Enforcing study discipline is named among the things not done by the flashcards skill in the law-student plugin, which is part of Anthropic's claude-for-legal repository.